**Go SDK for Claude: need a body field that isn't in the params struct. How?**

Pass `option.WithJSONSet` as a request option. The Anthropic Go SDK uses it to add an undocumented field to the JSON request body. Its first argument is a path in sjson syntax, where a dotted path such as `some.json.path` reaches a nested field, and its second argument is the value to put there.

```go
message, err := client.Messages.New(context.TODO(), params,
	option.WithJSONSet("some.json.path", map[string]string{"my": "object"}),
)
```

The variable `params` is an ordinary `anthropic.MessageNewParams` value, and the path and map are placeholders for your own field. For an undocumented parameter that belongs in the query string, the matching option is `option.WithQuery()`.